**Does my project's CLAUDE.md override my personal one?**

*I assumed the most specific file wins, so `./CLAUDE.md` would replace `~/.claude/CLAUDE.md`. Right?*

No. Claude Code doesn't pick a winner among CLAUDE.md files, the markdown files of persistent instructions you write for Claude. Every one it discovers is concatenated into context, starting with the broadest scope and ending with the most specific. The possible locations are:

- Project scope: `./CLAUDE.md` or `./.claude/CLAUDE.md`
- User scope: `~/.claude/CLAUDE.md`
- Organization: managed policy

Your personal instructions in `~/.claude/CLAUDE.md` and the project's instructions therefore both reach Claude, along with any CLAUDE.md your organization supplies as managed policy.